Dmitri is a freelance developer building an online shop for a bakery. Some days he hands AI everything, other days he does it all by hand, and he never makes the choice on purpose.

The competency he is missing is Delegation, one of four in the 4D Framework for AI Fluency from Claude Academy's AI Fluency for Builders course. Delegation means deciding what AI handles and what stays with you. For builders, it covers decisions about what AI should and shouldn't handle in their builds.

Dmitri can apply it by going through the project's tasks and assigning each one. He might give AI the first draft of the product pages and keep the delivery rules he agreed with the owner. Delegation sits with Diligence in the framework's outer loop, which guides bigger decisions about when and how to use AI.